A developer on a Mac asks Claude to start a test server in the terminal pane of Claude Desktop's Code tab. Claude can see the pane's output but cannot run anything there, while the administrator insists that nothing was switched off.

The Claude for Government setting involved is **Terminal panel tools**, on by default under **Integrations** on the admin portal's **Config** page. It lets Claude run commands in the Code tab's Terminal panel, and those commands run as the user outside of Claude's sandbox. On macOS and Linux, Claude Desktop 4.23118.0 or later lets Claude only read the panel in local sessions wherever **Allowed network hosts** or **Allowed workspace folders** restricts access. The administrator should check whether either of those is restricting access for this developer. Turning off **Shell commands** would turn the panel tools off as well.